# Questions and answers about the Miggo plugin for Claude

**Which system does the plugin connect Claude to?**
It connects Claude to the user's Miggo security environment. The plugin, listed in the Claude marketplace at claude.com/marketplace/plugins/miggo, is an MCP server (a server that supplies Claude with callable tools) for Miggo's public API.

**How does a user work with it?**
Miggo's listing says that users work in natural language. It names risk assessment, threat investigation, onboarding of security teams and prioritization of remediation as the uses, and it says they apply across the user's entire environment.

**Which data can be queried?**
Services, endpoints, vulnerabilities, findings, dependencies and third-party integrations are all covered. In tool names, these appear as the prefixes `services`, `endpoints`, `vulnerabilities`, `findings`, `dependencies` and `third_parties`.

**Do some resource types have more listed tools than others?**
No. Each of the six has four listed tools, and the endings are always the same: `_search`, `_get`, `_count` and `_facets`. For vulnerabilities, the set is `vulnerabilities_search`, `vulnerabilities_get`, `vulnerabilities_count` and `vulnerabilities_facets`. Dependencies follow suit with `dependencies_search`, `dependencies_get`, `dependencies_count` and `dependencies_facets`.

**Are the listed tools named after the four uses?**
They are not. The tool names are organized by resource type, as in `services_search` or `findings_get`, whereas assessing risk, investigating threats, onboarding security teams and prioritizing remediation are goals that the Miggo listing says a user can pursue in natural language.